**`allowed_hosts` entries are exact; tool entries include subdomains**

`allowed_hosts` belongs to a cloud environment with `limited` networking in Claude Managed Agents (beta header `managed-agents-2026-04-01`), and each entry matches one exact host unless it begins with `*.`. A domain list on `web_search` or `web_fetch` is looser, because a tool entry covers its subdomains. For the tool entry `docs.example.com`:

| `allowed_hosts` | Covers the entry? |
| --- | --- |
| `["example.com"]` | No |
| `["docs.example.com"]` | Yes |
| `["*.example.com"]` | Yes |